**Commit Commands Plugin: drafting and reviewing commit messages**

The Commit Commands Plugin from Anthropic gives two related tips about commit messages in its README. One is to let Claude draft them, on the grounds that "The commit message analysis learns from your repo's style". The plugin's `/commit` command examines recent commit messages in order to match that style. The other tip is about checking the result: the README says to always review the commit message and the changes before pushing.